Someone who wants a printable flow diagram of their budget, or one to put in a presentation, can give the figures to Claude and receive a Sankey diagram, a chart whose bands are sized by amount. The same approach works for the numbers of a job search or of energy use. The plugin behind this is Sankey Diagram Maker, which Pagespool makes.